Empty or zero values in the skill-creator viewer can come from a hand-written benchmark file whose field names or nesting are off. Two mistakes are documented as causes: naming the field `config` when it should be `configuration`, and putting a run's `pass_rate` at its top level instead of inside `result`. The viewer matches names exactly. The instruction in skill-creator's `references/schemas.md` (anthropics/claude-plugins-official) is: "Always reference this schema when generating benchmark.json manually." The field name that the viewer expects in each run is shown here:

```json
"configuration": "with_skill",
```